A paralegal preparing a contract review table for an acquisition notices that some answers must be copied word for word, some are dates or amounts of money, and some come from a short menu. She wonders how the standard template keeps these apart.

The "M&A Diligence — Standard" schema, in the tabular-review skill of the corporate-legal plugin in Anthropic's claude-for-legal repository, gives each column one of five types:

- `verbatim` is used for `counterparty`, `governing_law` and `notices`.
- `classify` picks an answer from a fixed `options` list.
- `date` is used for `effective_date`.
- `duration` is used for `term`, `termination_notice` and `confidentiality_term`.
- `currency` is used for `liability_cap` and `minimum_commitments`.

The counterparty column shows what verbatim asks for:

```yaml
- id: counterparty
  label: "Counterparty"
  type: verbatim
  prompt: "Name the contracting party other than the target entity, exactly as it appears."
```